A freelance developer looks after two clients who both want Claude to encrypt with keys kept in their own Azure Key Vault. The first runs a crossword-clue generator on the Claude API. The second is a brewery whose staff use Claude Enterprise. She assumes a single checklist will serve both.

The feature is customer-managed encryption keys (CMEK), and its reach depends on the product. For the crossword client on Claude Platform, a key is added in the Claude Console and then attached to a chosen workspace. For the brewery on Claude Enterprise, there is no workspace step: CMEK covers the entire organization, and only one key can be added.

She therefore writes two checklists. Both carry the same warning, because attaching the key on Claude Platform and adding it on Claude Enterprise are permanent, with no way to remove or replace the key afterward.